**Wire-level recording: step one for lost Claude reasoning**

Wire-level recording saves the exact JSON body of every request a harness sends to the Claude API, in send order, for a few ordinary conversations. It opens any diagnosis of preserved thinking, the check on models such as Claude Fable 5.1 and Claude Haiku 5.5 that invalidates a `thinking` block once the system prompt, tools or messages before it change. When an application cannot record its bodies yet, building that ability is the first code change to make, because all later measurements are taken through it.